**Q: 400 error from the Messages API after I put a schema file in `output_config.format`. How do I tell which part Claude rejects?**

Compare the file against the structured outputs schema rules, which define the JSON Schema features that Claude's structured outputs support. Structured outputs constrain the response to the schema you send, and a schema containing an unsupported feature returns a 400 error, so remove any such feature. While you're editing, set `additionalProperties` to `false` on each object and drop keywords that don't belong to JSON Schema, like `nullable` from OpenAPI. This `output_config` value uses only basic features and makes a good baseline:

```json
{
  "format": {
    "type": "json_schema",
    "schema": {
      "type": "object",
      "properties": {
        "email": {"type": "string"},
        "demo_requested": {"type": "boolean"}
      },
      "required": ["email", "demo_requested"],
      "additionalProperties": false
    }
  }
}
```